The internal cost sheet from the quote-build skill in Anthropic's Claude for Manufacturing plugin holds the cost buildup with every source. It shows each rate's value against its origin: `MFG_LABOR_RATE`, "plant profile, confirmed by <name> on <date>", or "plant profile, placeholder". Hours per operation appear with rung (the ranked source of hours), path, cutting data basis, setup and run, range, variance and drivers. The comparables, the margin line and the figures block complete it. An assumption that reveals pricing policy, such as which margin rule applies to which customer, is internal and never sits inside the customer quote.